Sometimes a presentation has the right slides in the wrong order, or lacks the transitions and agenda that tie its sections together. "Reorder slides to lead with recommendations first" changes the sequence, "Add transition slides between each major section" marks the breaks, and "Create an agenda slide that reflects the current structure" adds an overview. These are deck restructuring prompts for the Claude for PowerPoint add-in.